**My agent's first push gets refused, and then it retries on a permitted branch. Can I avoid that wasted attempt?** This is on self-hosted Claude Managed Agents, with `refs/heads/agent/` in `git.allowed_push_refs`.

State the target branch in your prompt. The `git.allowed_push_refs` setting defines where agents may push, but your server names those allowed branches to the agent only after it has refused a push, which matches the pattern you're seeing. Since `refs/heads/agent/` covers every branch under that prefix, an instruction like this gives the agent a valid destination from the start:

```text
Fix the failing tests and push your changes to agent/fix-tests.
```